In Enterprise Search, a plugin from Anthropic's knowledge-work-plugins repository, each source is an MCP connection. A source here is one of the company's tools, such as chat, email, a wiki or a CRM. Users expand what Claude can search by adding more sources in their MCP settings. According to the plugin's README, the more sources are connected, the more complete the search results.